**Q: Our Zoom webinar makes people sign up first. How does my embedded web client get someone in?**

Register the person through the Zoom API before joining. The Meeting SDK webinars reference in the Zoom plugin for Claude (Anthropic's knowledge-work-plugins repository) lays out three steps for a webinar that requires registration: POST `email`, `first_name` and `last_name` to the webinar's registrants endpoint with a Bearer access token, take `response.data.registrant_id` as the registrant token, and pass that token as `tk` to `client.join()`.

```javascript
const response = await axios.post(
  `https://api.zoom.us/v2/webinars/${webinarId}/registrants`,
  {
    email: 'attendee@example.com',
    first_name: 'John',
    last_name: 'Doe'
  },
  { headers: { 'Authorization': `Bearer ${accessToken}` }}
);

const registrantToken = response.data.registrant_id;

await client.join({
  // ... other params
  tk: registrantToken,
});
```